# FAQ: why old Claude Code session data is still on a computer

These answers cover Claude Enterprise organizations with the HIPAA configuration applied. `cleanupPeriodDays` is the setting for how long local data is kept before automatic deletion.

**Who is responsible for session data on a developer's computer?**
Your organization. Local sessions of Claude Code (terminal or the Code tab of Claude Desktop) and of Cowork store their data on the computer, and securing and deleting it falls to you.

**Does that include cloud sessions and Remote Control?**
Cloud sessions live on Anthropic's servers. Remote Control transcripts are kept on Anthropic's servers and also on the computer.

**A laptop sat unused for longer than `cleanupPeriodDays`. Why wasn't its data deleted?**
Claude Code's retention sweep, the cleanup that applies this period, is triggered only by someone starting Claude Code. With no launch there is no sweep, and the data is kept.

**When does Claude Desktop remove inactive Code tab sessions?**
Under the HIPAA configuration, it can delete local Code tab sessions that have been inactive for longer than `cleanupPeriodDays`. It does so only while it is running, online, and signed in to your organization as the developer who owns those sessions.

**Does starring a session protect it from that deletion?**
No. Starred sessions can be deleted too.

**Why are SSH sessions still listed after the others disappeared?**
Claude Desktop leaves them in the session list, with titles, folder paths, and branch names, until the developer removes them. Unsent messages and conversation copies can outlast even that removal. Check the Claude Desktop data folder and any folder in `~/.claude/projects/` with a name beginning `ssh-`.